**Six tools for creating accounting records from Claude**

Creating an account, an asset, a bank account, a folder or a tag each matches a tool name in one Claude marketplace plugin: `create_account`, `create_asset`, `create_bank_account`, `create_folder` and `create_tag`. A sixth tool, `create_income_expenses_bulk`, names income and expenses together with the word bulk. All six creation tools appear in the listing for stub, the plugin described on claude.com as "Super simple AI native accounting".